Two data analysts compared notes in early December 2026. One paid for her own Claude Max subscription; the other used Claude through his company's Team plan. Both wanted to use Anthropic's science tool inside Claude, and they asked which of them would get it first.

The order was set out in Anthropic's changelog entry of December 2, 2026 about Claude Science (beta), whose access was moving from a standalone app into Claude on the web and desktop app. According to that entry, the change was rolling out to Pro, Max, and Ultra plans first, with Team and Enterprise plans to follow. The Max subscriber was therefore in the first group and could use it by adding the Claude Science plugin once it reached her. Her colleague on the Team plan was in the later group.